After years of auditing industrial projects, a verifier is tired of spending most of his week checking rows of data. He wonders whether any certification company hands that checking to software while keeping people in charge of the hard decisions.

Isometric claims to work this way. It describes itself as "the agentic certification platform for the industrial economy", where "agentic" refers to its use of AI agents. According to its listing in the Claude marketplace, those agents work alongside human verifiers and review every data point. The stated purpose is that "expert judgment is freed for the calls that matter."

In Isometric's own account, then, the work is shared: the AI agents review all of the data points, and human verifiers remain part of the process, applying their expertise to the important calls.